**Q: What happens if the reviewing agent keeps rejecting drafts and the writing agent never gets it right?**

The loop stalls. Anthropic's April 2026 article on multi-agent coordination patterns lists this as a weakness of the generator-verifier pattern, where a generator agent revises its output in response to a verifier agent's feedback. If the generator can't address that feedback, the system oscillates without converging. Anthropic's remedy has two parts: a maximum iteration limit, and a fallback strategy for when the limit is reached. It gives two examples of a fallback: escalating to a human, or returning the best attempt with caveats. Together, the limit and the fallback keep the stall from becoming an infinite loop.